**Q: While adding a custom connector I noticed something called "Auto-connect." A friend who manages another company's Claude account has never seen it. What is it, and do I need to configure it first?**

"Auto-connect" lets members of your organization connect to a custom connector without signing in themselves. It appears for Team and Enterprise plans in Organization settings > Connectors, at the step where you click "Add," hover over "Custom," and select "Web" to add a remote MCP (Model Context Protocol) server.

Only some organizations see the option, so it can appear for you and not for your friend. You don't configure it first. Add the connector with its server URL and sign-in method, and set up "Auto-connect" after the connector has been added.